`ffmpeg` processes audio and video in a Claude Managed Agents (beta) cloud sandbox, the isolated container that Anthropic hosts for `cloud` environments. ImageMagick manipulates images there through its `convert` and `identify` commands. Two further tools deal with documents: `pandoc` performs document conversion, and LibreOffice, running headless, converts Office documents. All four are pre-installed, so the agent can use them immediately.